**Q: I'm new to n8n and can never remember which nodes exist. If I connect it to Claude with the n8n plugin, is there anything in there for looking nodes up?**

There are three tools for working with n8n nodes in the n8n plugin for Claude. `search_nodes` searches for nodes, `get_node_types` retrieves node types, and `get_suggested_nodes` returns suggested nodes. All three appear in the tool list on the plugin's Claude marketplace page, next to `validate_workflow` and `create_workflow_from_code`. The same page describes the plugin as a way to talk to your n8n instance directly from Claude and to create and test automations.